**Three API names, can't tell them apart**

*Claude Code Analytics, Usage and Cost Analytics, Compliance. I've been treating them as versions of the same report. What's each for?*

They're separate APIs that answer different questions.

The Claude Code Analytics API helps you understand and optimize your team's development workflow in Claude Code. It returns daily aggregated metrics such as sessions, commits, pull requests, and tool acceptance counts for Claude Code usage on the Claude API.

The Usage and Cost Analytics API tracks token usage and cost across your organization.

The Compliance API retrieves audit and activity data.

To learn how many pull requests developers created through Claude Code, use the first. For organization-wide token consumption and spend, use the second. When you need audit data, use the third.